Omar logs Claude's answers about inventory charts into a spreadsheet. His Python code grabs only the last piece of each response. Some rows end up holding a fragment while the actual number is missing.

A Messages API response carries a list of content blocks in `response.content`, and more than one can be text. Models that think can emit several text blocks, and the answer is not always in the last one. The Claude Cookbook's zoom tool notebook therefore joins every text block of the final turn:

```python
answer = "\n".join(block.text for block in response.content if block.type == "text")
```

The filter on `block.type == "text"` skips blocks of other types, and the newline keeps the pieces separate. The notebook uses this join in both its hand-written loop and its `tool_runner` version. Omar can replace his last-block lookup with this one line.